Phase 2 of the agent playbook from Anthropic's forward deployed engineering (FDE) team is named Discover and design, and it follows prioritization. It contains four of the methodology's 13 steps: 02 Discover the use case, 03 Design the agent architecture, 04 Design the agent platform, and 05 Design the acceptance criteria. The FDE team runs discovery and design together in this phase, on the grounds that each one sharpens the other.